Up to $100K in additional API credits may be available to a startup, with the claim made through the startup's VC (its venture capital investor). Eligibility is not promised to every company; Anthropic says only that a startup may qualify. This statement appears on the page for Anthropic's early-stage founder program, Claude Startups.